**I assume the status in the code-modernization plugin's live progress pane is Claude summarizing where it thinks the project stands. Is that how it works?**

No. A model guesses nothing that appears in the pane, the early-access panel that this Claude Code plugin draws beside the transcript. Its contents come from two places on disk. One is the set of files that the plugin's commands write under `analysis/<system>/` and `modernized/<system>/`, where `<system>` stands for the system being modernized. The other is the legacy code itself. If a fact has not been written to disk, the pane does not fill the gap with an estimate; it shows that fact as missing.